Roles held in a parent organization give no access to an organization's Security posture page in claude.ai. The rule covers every source of access, whether **Owner**, **Primary owner**, or a custom role: the member has to hold the role in the organization itself. Two further limits apply. A role works only if Security posture is available to the organization, and a member whose roles give no access cannot see the page at all.